**Changing `thinking` or `tool_choice` between requests: what cache diagnostics report**

Consider two calls to Claude's beta Messages API (`POST /v1/messages`) with identical `model`, `system`, and `tools`, where the second alters another prompt-affecting parameter such as `tool_choice` or `thinking`. This is among the situations in which the API offers no diagnosis of the prompt cache miss, even though it handles the request normally. The response's `diagnostics.cache_miss_reason` is then `BetaCacheMissUnavailable`, with `type` set to `"unavailable"`.